**Q: So I've got an external key ID and I'm in Go. To fetch, edit or remove that key, do I need a params struct each time, the way I do with user profiles?**

Only the edit needs one. In the Anthropic Go SDK (anthropic-sdk-go), `client.Organization.ExternalKeys.Get` and `client.Organization.ExternalKeys.Delete` take just a context and the external key ID string. `client.Organization.ExternalKeys.Update` adds an `anthropic.OrganizationExternalKeyUpdateParams` body. All three target /v1/organizations/external_keys/{external_key_id}: `Get` uses GET, `Update` uses POST and `Delete` uses DELETE. You get `*anthropic.ExternalKey` back from `Get` and `Update`, and `*anthropic.OrganizationExternalKeyDeleteResponse` from `Delete`, each with an error.

```go
// client is your SDK client, externalKeyID is a string
key, err := client.Organization.ExternalKeys.Get(ctx, externalKeyID)

// body is an anthropic.OrganizationExternalKeyUpdateParams
updated, err := client.Organization.ExternalKeys.Update(ctx, externalKeyID, body)

resp, err := client.Organization.ExternalKeys.Delete(ctx, externalKeyID)
```